Mend AppSec MCP, an application security (AppSec) listing in the Claude marketplace, lets security teams ask Claude for five kinds of work on their Mend.io data. Claude can summarize critical findings, identify remediation work that is overdue or blocked, compare risk across applications or teams, surface trends, and generate executive-ready security updates.